After a file has been uploaded to the Claude Files API, later message requests point at it by its `file_id`. A Go program gets that identifier from the upload call itself. In the Anthropic Go SDK, version 1.65.0 or newer and with no beta header, `client.Files.Upload` hands back metadata, and the `file_id` is found in its `ID` field.

```go
// report is an open file
meta, err := client.Files.Upload(ctx, anthropic.FileUploadParams{
    File: anthropic.File(report, "report.pdf", "application/pdf"),
})
if err != nil {
    log.Fatal(err)
}
fmt.Println(meta.ID)
```